A computer science student, Amara, is patching a module under `src/anthropic` in Anthropic's Python SDK. She needs the SDK's base model class, and she also needs a library that not every user will have installed. She is unsure how to write either line.

The repository's CLAUDE.md (anthropics/anthropic-sdk-python) requires relative imports inside `src/anthropic`. The first line looks like this, and the absolute `from anthropic... import` form is never used:

```python
from ..._models import BaseModel
```

Imports also belong at the top of the module. A lazy import, meaning one placed later instead of at the top, is allowed only with a comment saying why. The guide's example reason fits Amara's second case: the lazy import keeps an optional or host-only dependency out of `import anthropic`. She writes that reason in a comment beside the deferred import.